Season statistics for an amateur football league sit in text files that grow with every match. The league app's developer wants Claude to read and correct them, without one read returning a whole decade of results.

The Claude API text editor tool covers viewing and editing files, and one optional field handles the size. The basic declaration is:

```json
{"type": "text_editor_20250728", "name": "str_replace_based_edit_tool"}
```

Adding `max_characters` caps the output of `view`, the command that returns file contents or a directory listing. The number below is this developer's own choice:

```json
{"type": "text_editor_20250728", "name": "str_replace_based_edit_tool", "max_characters": 8000}
```

No `input_schema` is passed. The tool is Anthropic-defined, and its schema is built into the model and cannot be modified. The app's code still performs each file action and must verify that every `path` stays within the project root.